After a brief network drop, an online tutoring company's session recorder stayed silent for the rest of the lesson. The site reliability engineer had assumed the feed would resume by itself.

Zoom RTMS, the WebSocket protocol that streams live Zoom media, does not reconnect automatically. The Zoom Plugin's RTMS connection reference, in Anthropic's knowledge-work-plugins repository, makes reconnection the application's responsibility and gives two time limits. The media server tolerates 65 seconds of keep-alive lapse before timing out, and the signaling server, which handles the control messages, gives 60 seconds to reconnect. Its example retries with exponential backoff when the socket closes, doubling the delay each time up to 30,000 ms:

```javascript
ws.on('close', () => {
  // Implement exponential backoff
  setTimeout(() => reconnect(), retryDelay);
  retryDelay = Math.min(retryDelay * 2, 30000);
});
```

The retry logic itself is the engineer's to implement.